To get a prototype working, a platform team gave its cloud-hosted Claude Code agents a broad service account and direct access to outside APIs. Now nobody can say which calls the agents made last week.

A secured cloud deployment of Claude Code or Agent SDK agents handles this with a proxy and tight permissions. The team runs a proxy, such as Envoy with its `credential_injector` filter. It validates requests, enforces domain allowlists, injects credentials and forwards the requests to external APIs. All traffic is logged at the proxy for audit purposes, which gives the team the record it lacked.

The agent's service account is cut down to minimal IAM permissions, and sensitive access is routed through the proxy where possible. These steps accompany a private subnet and firewall rules that block all egress except to the proxy.